An operations lead at a translation agency keeps asking her developer how much of today's bulk job with Claude has gone through and how much has failed. He has been estimating from the clock. The Claude API's Retrieve a Message Batch endpoint (`GET /v1/messages/batches/{message_batch_id}`, beta reference) gives him real numbers. Its example response includes an overall `processing_status` of `"in_progress"` and a `request_counts` object with five named counts:

```json
"processing_status": "in_progress",
"request_counts": {
  "canceled": 10,
  "errored": 30,
  "expired": 10,
  "processing": 100,
  "succeeded": 50
}
```

He can put `succeeded`, `processing`, `errored`, `canceled` and `expired` on a status screen for her. Since the endpoint is idempotent and meant for polling, the screen can refresh by repeating the same request.